A consultant building an IT provisioning portal for a chain of dental clinics wants the portal to configure Claude inside the clinics' Slack by script, so that nobody has to click through screens for each new office. Before she quotes the work, she needs to know whether the client can use such an interface at all.

The interface is the Claude Tag API on Claude Platform, which holds Claude's settings for Slack channels and workspaces. Two conditions apply. It is open only to Claude Enterprise organizations, so her first question is whether the clinic chain is one. It is also in beta, and its beta header is `experimental-claude-tag-2026-10-21`. If the client is a Claude Enterprise organization, she can plan the portal around the API and note its beta status in the quote. Otherwise the API isn't available to them.